For a sales demo portal, the designer has asked that the embedded Zoom meeting video open at 1000 by 600. Wen, the front-end engineer, wants those dimensions in place from the start, before anyone joins.

In Zoom Meeting SDK Web Component View, which embeds a meeting inside a container element on the page, the initial video size is an option of `client.init()`. It sits under `customize.video.viewSizes.default` and takes a `width` and a `height`. The Component View skill in the partner-built Zoom plugin for Claude (anthropics/knowledge-work-plugins) passes it in the same call as `zoomAppRoot`, the option that names the container element:

```javascript
await client.init({
  zoomAppRoot: element,
  customize: {
    video: {
      viewSizes: {
        default: { width: 1000, height: 600 }
      }
    }
  }
});
```

Here `client` is the instance returned by `ZoomMtgEmbedded.createClient()`. Wen calls `init()` with these values first and `client.join()` afterwards.